On Claude Platform, the feature called Enterprise Frontier Safeguards, abbreviated EFS, has beta status. Its use falls under whatever agreement a customer holds with Anthropic. Examples of such agreements are the Internal use only terms, the Commercial Terms of Service (https://www.anthropic.com/legal/commercial-terms) and the Service Specific Terms (https://www.anthropic.com/legal/service-specific-terms). An organization configures EFS in the Claude Console.